**Audit log exports appear as two activities**

*I assumed an audit log export was one event in the compliance feed. How would I tell whether somebody actually downloaded the file or only kicked off the export?*

There are two separate activity types in `GET /v1/compliance/activities`, the Claude API's compliance activity feed. An `audit_log_export_started` activity is recorded when an export is initiated. It can include `from_date` and `to_date`, the start and end dates of the export range, and both are optional and may be null. An `audit_log_export_accessed` activity is recorded when the export file is accessed or downloaded through its signed URL. Look for the first type to learn who initiated an export and for which range, and the second type to learn that the file was retrieved.